To mark a merge commit as a release, the maintainer attaches an annotated tag to that commit's SHA and then pushes tags to `origin`:

```
git tag -a validate-plugins/vX.Y.Z -m "..." <SHA> && git push origin --tags
```

Here `<SHA>` stands for the merge commit and `X.Y.Z` for the version number, so the finished tag follows the form `validate-plugins/vX.Y.Z`. This is how releases are tagged for validate-plugins, the CI action for Claude plugin marketplace repositories that lives in `anthropics/claude-plugins-community`.